A compliance officer has heard colleagues in contracts talk about using Claude, and she wonders whether any of her own recurring work would fit. Anthropic's Claude for legal adoption roadmap gives her a starting list. For compliance and regulatory teams it names five use cases: regulatory filing preparation and review, audit response and gap analysis, policy drafting and jurisdictional comparison, AI governance and vendor review, and KYC/AML (know-your-customer and anti-money-laundering) screening and escalation.

Anthropic explains that these teams work across structured filings and unstructured guidance, much of it in regulated jurisdictions, and says Claude can improve accuracy and timeliness across the program. The list is illustrative, not exhaustive. She can match her calendar against the five items and choose a document-heavy, standard-shape task with human review before it ships.